**Our added Compose host already has `tls.crt` and `tls.key`. Isn't that enough once the original host of our Claude Enterprise MCP tunnel is gone?**

No. When the first Docker Compose host is removed and added hosts that use its certificate stay, the certificate authority (CA) has to move. This is the only removal case that needs it. To make an added host the new first host:

1. Copy everything in the first host's `data/` except `connect-token`, keeping the same owner and mode.
2. Delete any transfer copy, but keep your backup of `data/`.
3. Move the daily renewal to that host.
4. Create both containers again there.

Before deleting `data/` on the departing host, confirm that the CA is on the new first host.